The first campaign brief that Claude Cowork drafted for Samir's dental supply company was accurate but flat. He remembers a brief from last year that the sales team liked, and he isn't certain which angle suits the new product.

Two practices improve the draft. One is adding an example to match: Samir drops last year's brief into the working folder, the folder he gave Claude access to in the Claude desktop app, and Claude matches its structure and voice.

The other is asking for options. He adds this to his prompt:

```
draft three versions with different angles
```

With three versions in hand, he can pick the one that works best, or mix the best lines from each into the final brief. The example settles how the brief should look and sound, while the options let him compare approaches.